**Mid-job, my worker posts progress on an async tool call, and one update consisted solely of `tool_reference` blocks. How do I clean that up?**

The Messages API answers that update with the 400 error ``a `tool_result` that holds a `tool_reference` block``, since a progress update on an async call can't include those blocks. Work through it in order:

1. Take the `tool_reference` blocks out of the update's `content`.
2. Your update had nothing else in it, so delete the whole `tool_result`.
3. If the `user` message is now empty, skip this request entirely and send the call's next result when it's ready.

Claude never receives the blocks that you removed. If it might need them, convert that call into an ordinary call whose single final result holds only those blocks.